**Header or body: stating the API version when counting Claude tokens**

The API version `2026-10-21` travels in different places depending on the platform. In the sample Token Count API calls for Microsoft Foundry and for Google Cloud (Anthropic managed), it goes in an HTTP header:

```bash
-H 'anthropic-version: 2026-10-21'
```

The sample call for Google Cloud (Google managed) omits that header and moves the version into the JSON payload:

```json
"anthropic_version": "2026-10-21"
```

The spelling changes with the location, so the header name has a hyphen and the Google managed body field, `anthropic_version`, has an underscore.